**Am I right that the Bio-Research plugin for Claude covers compounds, targets and clinical trials for drug discovery?**

Yes, Anthropic's Bio-Research plugin has an MCP server for each of those, and each is labelled with a category placeholder. For compounds, deepsense.ai provides a database of bioactive drug-like compounds, under `~~chemical database`. For targets, OpenTargets handles drug target discovery and prioritization, under `~~drug targets`. For trials, the NIH/NLM clinical trial registry is reached through another deepsense.ai server, under `~~clinical trials`. Two of the three servers therefore come from deepsense.ai and one from OpenTargets.